**Q: I run product at a mid-sized online store, and before I pitch this internally I'd like to know who else is doing it. Are any big names using Claude for shopping agents?**

A: Yes. In announcing its commerce agent blueprint, Anthropic said that many of the world's largest retailers, marketplaces, e-commerce platforms and travel companies use Claude to build agents that make shopping easier. It named Shopify and Priceline among its enterprise customers with such agents. Those agents let consumers use AI to search for what they want in plain language, then find it, compare it and buy it.